# How to offer GPL v3.0 object code online

The THIRD_PARTY_NOTICES.md file in the anthropics/skills GitHub repository reproduces the GNU General Public License v3.0 for FFmpeg 7.0.2. Section 6 of that License describes how object code may be conveyed together with its Corresponding Source, meaning all the source code needed to generate, install, run and modify the work. These steps follow its two online routes, 6(d) and 6(e).

1. **Choose a designated place.** Under 6(d) you may offer access to the object code there gratis or for a charge.
2. **Offer the Corresponding Source alongside it.** Access must be equivalent, given in the same way, through the same place, at no further charge. You need not require recipients to copy it when they take the object code.
3. **If you use two servers, post directions.** When the place is a network server, the Corresponding Source may sit on a different server, operated by you or a third party, that supports equivalent copying facilities. Maintain clear directions next to the object code saying where to find it.
4. **Keep it available.** Whichever server hosts it, you remain obligated to ensure availability for as long as needed to satisfy these requirements.
5. **For peer-to-peer transmission, inform the peers.** Subsection 6(e) permits this route provided you tell other peers where the object code and Corresponding Source are offered to the general public at no charge under 6(d).
6. **Check the format.** It must be publicly documented, with an implementation available to the public in source code form, and must need no special password or key for unpacking, reading or copying.

A separable portion of the object code whose source code is excluded from the Corresponding Source as a System Library need not be included when you convey the object code work.